Work in a folder is an option in the Claude Cowork chat bar that sets the working location: the place Claude reads context from and saves finished work back to. The location can be a folder on the user's computer, which is available in the Claude desktop app, or a Project, which keeps its own files, instructions, and memory across sessions.